**Avoiding the Open external link prompt**

When a connector in Claude opens a web link, the user is asked to confirm through the **Open external link** prompt. An author submitting to the Connectors Directory can spare users that prompt for destinations their own organization owns by declaring those destinations. Links to other web destinations still work but keep the confirmation. The optional list of declared destinations is called the allowed link URIs.